**Asking something mid-response without interrupting Claude Code**

You don't have to wait for Claude to finish, or stop it, to get an answer about the session. Claude Code can run a separate question alongside the turn in progress and leave that turn undisturbed. The separate question has access to the whole conversation so far, apart from the response Claude is currently producing. To ask one, use the side question command, `/btw`.